Where location access gets controlled depends on how a person reaches Claude. On consumer plans like Claude Free, Pro and Max, the privacy dashboard disables location use for product features such as web search. Control at the device level is what governs Claude's access to location data on non-web surfaces, a group that includes the mobile app and the browser extension.